# Worked example: an organization inventory script in TypeScript

An administrator wants a report of users, workspaces, rate limits and the service accounts in one workspace. The script uses beta list methods from `client.beta.organization` in the Anthropic TypeScript SDK. Here `client` is an SDK client, `workspaceID` names the workspace under inspection, and `params` stands for each call's request parameters object.

```ts
const org = client.beta.organization;

const users = await org.users.list({ ...params });
const workspaces = await org.workspaces.list({ ...params });
const orgLimits = await org.rateLimits.list({ ...params });

const wsLimits = await org.workspaces.rateLimits.list(workspaceID, { ...params });
const accounts = await org.workspaces.serviceAccounts.list(workspaceID, { ...params });
```

| Variable | Request | Return type |
|---|---|---|
| `users` | GET /v1/organizations/users | `BetaOrganizationUsersPage` |
| `workspaces` | GET /v1/organizations/workspaces | `BetaWorkspacesPage` |
| `orgLimits` | GET /v1/organizations/rate_limits | `BetaOrganizationRateLimitsPageCursor` |
| `wsLimits` | GET /v1/organizations/workspaces/{workspace_id}/rate_limits | `BetaWorkspaceRateLimitsPageCursor` |
| `accounts` | GET /v1/organizations/workspaces/{workspace_id}/service_accounts | `BetaServiceAccountWorkspaceMembersPageCursor` |

The report raises follow-up work, and each item maps to a method.

To look at one person, `org.users.retrieve(userID)` fetches a `BetaOrganizationUser`, and `org.users.update(userID, { ...params })` changes that user with a POST to /v1/organizations/users/{user_id}. For one workspace, `org.workspaces.retrieve(workspaceID, { ...params })` and `org.workspaces.update(workspaceID, { ...params })` return a `BetaWorkspace`, as does `org.workspaces.create({ ...params })`.

A missing service account is added with `org.workspaces.serviceAccounts.add(workspaceID, { ...params })`, a POST on the path that listed them, which returns `BetaServiceAccountWorkspaceMember`.

Rate limits differ by level. The organization-wide resource has `list` and nothing else. A workspace's limit can be changed with `org.workspaces.rateLimits.update(rateLimitID, { ...params })`, which takes the rate limit ID rather than the workspace ID as its first argument, posts to /v1/organizations/workspaces/{workspace_id}/rate_limits/{rate_limit_id} and returns `BetaWorkspaceRateLimit`.